**What stays readable in a project after disabling conversation search?**

*Claude Desktop on 3P, `mcp__session_info__conversation_search` is in `disabledBuiltinTools`. Are a project's threads now isolated from each other?*

Not fully. In Claude Desktop on third-party (3P), a project chat is where Claude starts a thread, which is a task of the project, for each piece of work. Listing `mcp__session_info__conversation_search` keeps project chats working, so Claude can still read the project's threads from the project chat.

Claude Desktop 20.12914.0 or later adds reading in the other direction. Even with that name listed, Claude in a thread can read the thread's project chat and that chat's other threads. The name that removes project chats altogether is `mcp__session_info__read_transcript`.